**Style guide: writing tool definitions that regex tool search can find**

These rules cover tools marked `defer_loading: true` for the Claude API's tool search tool, regex variant (`tool_search_tool_regex_20251119`). A deferred tool enters Claude's context only after a search discovers it, so its wording decides whether it gets used.

**Rule 1: use everyday keywords.** On models that support tool search, such as `claude-opus-5-5`, Claude searches with broad patterns like `".*weather.*"` and not exact matches. A tool named `wx_fc` described as "Returns station output" gives that pattern nothing to match. "Get the weather forecast for a location" does. Common words in descriptions improve discoverability.

**Rule 2: treat four fields as searchable text.** The tool name, description, argument names and argument descriptions are all searched. When a tool is missed, read all four, then try a likely pattern in Python:

```python
import re
re.search(r".*weather.*", "wx_fc", re.IGNORECASE)  # None: the name alone doesn't match
```

Matching ignores case, so there is no need to repeat a keyword in several capitalizations, and casing is never the reason for a miss.

**Rule 3: ship a complete definition.** Deferral does not permit a stub or an omission. Every tool that could be discovered needs its full entry in the request's `tools` array, or a `tool_reference` to it triggers a 400 error for a missing definition:

```json
{
  "name": "my_tool",
  "description": "Full description here",
  "input_schema": {
    "type": "object"
  },
  "defer_loading": true
}
```

**Rule 4: keep your examples.** Tool use examples work with deferred tools. When Claude discovers the tool, the API expands its `input_examples` along with the rest of the definition.